**`is_error`**

`is_error` is a property of the tool result block in the Claude API, the block that tells Claude what happened when your application executed a tool. Set it to `True` if an error occurred while running the tool, and to `False` when the result is successful. This Python block reports a successful run, with `tool_use` holding Claude's original request:

```python
{
    "type": "tool_result",
    "tool_use_id": tool_use.id,
    "content": "15:04:22",
    "is_error": False
}
```